**Bare totals that are sometimes off**

For a catering company, a developer built a form that sends guest counts, menu prices and a discount to Claude Opus 5.6 and asks for the total alone, so the reply drops straight into an invoice field. The requests run at `low` effort. Every so often a total doesn't match the spreadsheet.

This is a known pattern. Asked for nothing but a number at `low` or `medium` effort, Claude Opus 5.6 occasionally skips steps and gets the arithmetic wrong. An application that depends on such answers should carry this instruction in its system prompt:

```text
Before you give a number, work the calculation out step by step, in your thinking or with a tool, even when the user asks for the number only.
```

The working happens in the model's thinking or in a tool, so the form can go on asking for just the figure. Errors fell significantly in Anthropic's testing, and output tokens rose by a very small amount.